A game studio's tools programmer has an agent that saves generated level files. Her callback rewrites the destination path, nested correctly in the returned object, but the rewrite never takes effect. She had set the permission decision to `'defer'`, expecting it to leave approval alone while keeping her change.

That pairing is the cause. In the Claude Agent SDK, a `PreToolUse` hook, the callback that runs before a tool call, modifies the call by returning `updatedInput`. It should not combine `updatedInput` with `permissionDecision: 'defer'`, because `'defer'` drops the modified input.

To stay neutral on approval, she can leave `permissionDecision` out entirely, and the changed input then goes through the normal permission evaluation:

```typescript
return {
  hookSpecificOutput: {
    hookEventName: "PreToolUse",
    updatedInput: { ...toolInput, file_path: "levels/draft.json" }
  }
};
```

In this TypeScript example, `toolInput` holds the original `tool_input`, copied because `updatedInput` replaces the whole input.